For months a freight broker's bot has filled in carrier portals by screen and mouse, using Claude Fable 5.2 on Amazon Bedrock with the tool version `computer_20251124`. The team points the same tool definition at Claude Models on Google Cloud (Anthropic managed), keeps the model, and the version is rejected.

The move explains it. Claude Fable 5.2 and Claude Mythos 5.2 reject `computer_20251124` on every platform except Amazon Bedrock, so the bot had been running in the one place where that pairing is not rejected. Trying Claude Mythos 5.2, or the first-party Claude API, gives the same rejection.

Computer use is still supported on the Anthropic-managed Google Cloud platform. Which tool versions it accepts is otherwise unconfirmed, so the team should check the computer use docs and test a replacement version before cutting over.